**When our members try to sign in to a connector on our Claude Enterprise MCP tunnel, the browser gets redirected to a tunnel address and the page never loads. What did we misconfigure?**

The sign-in URL has to be one that your members' browsers can reach, and the tunnel address they're landing on isn't loading for them. Pick the method by which Claude finds your OAuth endpoints, and supply a reachable sign-in URL through that method.

If the method is a Tunnel OAuth configuration, the field to change is **Authorization endpoint**. Set it to the sign-in URL that members can open from their browsers.